**Does Terraform notice an API-side model change?**

*Terraform provider, Managed Agents. If I switch the model with a direct update, does it stick?*

Only until the next `terraform apply`. For an agent in Claude Managed Agents (beta) that the Terraform provider manages, a model change missing from the agent's resource gets undone: the apply changes the model back.

To make the migration last, write the `model` object into the agent's resource. It should hold the new model's ID along with the settings you chose, for example an effort level or an inference geo pin. Don't confuse this with `ant apply`, the other way to manage an agent's definition. After an outside update, `ant apply` refuses to run, whereas Terraform goes ahead and restores the old model.